Dynamic filtering changes what Claude's web search tool puts into the context window. Under basic web search, every result is loaded, and much of that content can be irrelevant to the request. From `web_search_20260209` onward, Claude writes and runs code that filters the results first, so only relevant content gets through and token use falls on search-heavy requests. The feature is available with Claude 4.6 and later models and with Claude Mythos Preview.